**"I asked for the fix, so why isn't my name on it?"**

Tomás, a backend engineer, tagged `@Claude` in his team's Slack channel and asked it to fix a failing deploy test. Later he filtered GitHub for pull requests under his own username and found nothing.

The pull request exists under a different author. Claude Tag acts with its own service accounts in Slack channels, not as the person who made the request, and the actions it takes are attributed to those accounts. Posts in Slack come from the Claude app, and pull requests show the Claude GitHub App as the author.

To find the work, Tomás should look for a pull request authored by the Claude GitHub App. Back in Slack, the result in the thread is posted by the Claude app rather than under his name.